An `Approve` function that returns `true` for every call is the implementation to rule out in a C# client of Claude Managed Agents (beta). `Approve` is your own code, called when a tool call pauses for approval, and it has two proper ways to decide: put the question to a person, or apply a rule that you wrote. For a run that nobody is watching, it denies. This version asks at the console, with `attended` as your own flag:

```csharp
bool Approve(string name, IReadOnlyDictionary<string, JsonElement> input)
{
    if (!attended) return false;
    Console.Write($"Allow {name}? (y/n) ");
    return Console.ReadLine() == "y";
}
```